**Runbook: the environment service key may have leaked**

**Scope.** Self-hosted sandboxes for Claude Managed Agents (beta) whose worker, the process that claims work and serves sessions, authenticates with `ANTHROPIC_ENVIRONMENT_KEY`. Workers on a cloud platform use that platform's credentials instead.

**Trigger.** The key turns up in a sandbox image, an environment file, or a log line, or you have any other reason to suspect exposure.

**Step 1: Rotate now.** Anyone holding the key is authorized to poll your environment's work queue and submit results back to sessions, so act on suspicion without waiting for proof. Revoke it and generate a replacement. Revocation is validated on every request and takes effect on the worker's next call.

**Step 2: Store the new key properly.** Put it in a secrets manager, and rebuild any image or file that contained the old one.

**Step 3: Size the exposure.** One key covers one environment's work queue. If that environment is shared, every session in it was within reach. If it serves a single trust boundary, such as one user, only those sessions were.

**Step 4: Review your logs.** Conversation content and tool outputs travel through the worker and stay in your environment. Once that content is delivered, Anthropic cannot see what the worker does with it, so retention, redaction, and deletion follow your own policies. If the key was logged, treat those logs accordingly.

**Step 5: Narrow the next incident.** Where sandboxes run untrusted code, consider provisioning a workspace and an environment per trust boundary, each with its own key.